**When saving data fails in an unpublished Claude artifact**

Storage operations that keep failing while you test an unpublished Claude artifact can have a simple cause: its age. One made in a chat before September 16, 2026 is a legacy artifact, and it must be published before its storage functions. Newer artifacts don't have this requirement and store data whether or not you publish them. Either way, artifact storage needs a Pro, Max, Ultra, Team, or Enterprise plan, used on the web or in Claude Desktop.